**Q: Okay, possibly silly question: I've got an AWS account and an empty `main.tf`. What comes first if I want Terraform managing Claude Platform on AWS?**

Start in the AWS Console, where you create your first workspace. Note its ID and its AWS region, because the Anthropic Terraform provider needs both. Then write the provider block:

```hcl
provider "anthropic" {
  platform       = "aws"
  aws_region     = "us-west-2"
  aws_account_id = "123456789012"
  workspace_id   = "wrkspc_01AbCdEf23GhIj"
}
```

Swap in your own values for the last three lines. `workspace_id` is the ID of the workspace you made, `aws_region` is the region of that workspace, and `aws_account_id` is the account your AWS credentials belong to. None of the four arguments is optional on this platform.